Go is already the daily toolchain for an engineer writing a bus-timetable question service, so he would like Claude Platform's `ant` CLI compiled from source too. He needs its latest version to sign in as an admin of his Claude Console organization.

Installing from source works with Go 1.26.11 or later. The module path includes `v2`:

```bash
go install github.com/anthropics/anthropic-cli/v2/cmd/ant@latest
```

The `ant` binary lands in `$(go env GOPATH)/bin`. If that directory is missing from his `PATH`, this line adds it:

```bash
export PATH="$PATH:$(go env GOPATH)/bin"
```

Running `ant --version` and comparing the result with the newest entry on the CLI's GitHub releases page confirms that the build is current.